**Code review: task budget bookkeeping in a Python agent**

The agent under review calls the Claude API with `claude-opus-5-6` and the beta header `task-budgets-2026-03-13`. It sets a task budget, the advisory token allowance that Claude paces itself against during an agentic loop, and it sometimes replaces old messages with a summary of its own. The submitted logic was:

```python
# after every response
tokens_spent_so_far += tokens_used_this_request

task_budget = {"type": "tokens", "total": 128000}
if just_compacted:
    task_budget["remaining"] = 128000 - tokens_spent_so_far
```

**Comment 1: the counter moves too often.** The spent figure is meant to change only when the agent replaces the history. Incrementing it after each response ties `remaining` to per-request usage, and `remaining` should not be decremented that way.

**Comment 2: the counter measures the wrong set of tokens.** What gets subtracted from `total` is the usage of messages removed from the history up to now. This version also includes messages that the agent still sends. The server counts those itself, and the same goes for the inserted summary, so none of them belong in the subtraction.

**Comment 3: the `if` drops the value.** Once a compaction has happened, `remaining` has to accompany all subsequent requests. Here it vanishes on the request right after the compacting one.

The suggested shape, shown for 45,000 tokens of removed history:

```python
# changed only when the history is replaced
tokens_spent_so_far = 45000

output_config = {
    "effort": "high",
    "task_budget": {
        "type": "tokens",
        "total": 128000,
        "remaining": 128000 - tokens_spent_so_far,
    },
}
```

**Comment 4: a simpler option exists.** If the team removes summarization and always resends the full uncompacted history, the agent should omit `remaining` altogether and leave the countdown to the server.